A newcomer to the Claude API who needs to obtain an API key and send a first request has a starting point on Claude Academy. The same run of lessons goes on to holding multi-turn conversations, writing system prompts, working with temperature, streaming responses and producing structured data. These topics make up the module named "Accessing Claude with the API", which opens the course "Building with the Claude API".